**Skipping other mods' hooks in Claude Code**

Bypassing the hooks that other mods registered is open only to a Claude Code mod running in one of two tiers, `prepend` or `append`. The scope of `prependPlugins` and `appendPlugins` shows who is able to put a mod there. Each tier has its own set of tiers it may jump to, listed in the `to` entry under `type Next<` in the type declarations. The call that performs the skip is `next.to`.